A brand manager at a coffee roaster has rules about tone and wording: no exclamation marks, short sentences, certain product names always capitalized. She is tired of restating them whenever she asks Claude for marketing copy and wants them applied without reminders.

In the Marketing plugin for Claude, users configure their brand voice and style guide in local settings. Doing so gives them automatic enforcement of brand standards. The step for her is to put the roaster's brand voice and its style guide into those local settings, and the automatic enforcement depends on that configuration.

Brand voice management is one of the areas the Marketing plugin covers. She can also check a particular piece of content against her brand voice and style guide by running the plugin's review command:

```
/brand-review
```